Detector D3's after-death check in the anthropics/healthcare fraud-detection skill is driven by a member's date of death, stored in the column `dod`. That column sits beside `dob`, `sex` and `zip`, which are there as context for adjudication and synthesis. All four values are copied straight from the payer's member master into a table keyed on `bene_id` with a single row for each person. In the skill's canonical schema, that table is named `members`.